Lucía is finishing a mobile app release on a subscription plan when Claude Code displays "You've hit your Opus limit". She remembers a teammate who was locked out until a reset and starts to close her laptop for the day.

She doesn't have to stop. Her message names one model family. After "You've hit your Opus limit" or "You've hit your Sonnet limit", switching to a model outside the named family keeps the developer working. In the terminal she runs:

```text
/model
```

and picks a model that isn't Opus, such as Sonnet. Switching with `/model` also saves her choice as the default.

The wording of the message matters. "You've hit your session limit" and "You've hit your weekly limit" describe a usage window shared across all models, and `/model` doesn't restore access in those cases.